**Q: We're on a Claude Team plan with OneLogin SSO. I read about an email mismatch between SCIM and SSO that locks people out. Should I audit our SCIM mappings?**

There is nothing to audit on that front, because Team plans have no SCIM provisioning. The mismatch arises when SCIM (automatic provisioning of seats from the identity provider) sends Claude one email value and the SAML single sign-on login sends another. Without SCIM, that conflict cannot occur, so the scenario doesn't apply to a Team plan. The organizations exposed to it are those on Claude Enterprise plans and Console organizations, and only where SCIM provisioning is in use.